**Since `_request_id` is okay to use, I take it underscore names in Anthropic's Python package are generally fair game?**

That reads too much into one exception. In the Anthropic Python SDK, `_request_id` is public even though its name begins with `_`. It is the property, set from the `request-id` response header, that most methods such as `client.messages.create()` put on the object they return, so code like `message._request_id` is a supported use.

For everything else the usual Python convention applies. Other properties, methods, and modules whose names have an `_` prefix are private unless they are documented otherwise. Before you depend on some other underscore-prefixed name that you spotted in the package, confirm that it is documented as public, and treat it as private if it isn't.